# Annotated listing: the call that gives a session its memory

This Python snippet starts a Claude Managed Agents session on the Claude API for a meal-planning agent. It attaches a memory store (beta), a set of text documents that remains after the session ends. The objects `client`, `agent`, `environment` and `store` already exist.

```python
session = client.beta.sessions.create(
    agent=agent.id,
    environment_id=environment.id,
    resources=[
        {
            "type": "memory_store",
            "memory_store_id": store.id,
            "access": "read_write",
            "instructions": "Household likes and dislikes. Read before proposing a menu.",
        }
    ],
)
```

**`sessions.create`.** Attaching is a session operation, so its beta header is `managed-agents-2026-04-01`. The `agent-memory-2026-07-22` header belongs to memory store endpoints and isn't the one for this call.

**`resources`.** This array (`Resources` in C# and Go) is the single opportunity to choose stores. Once the session is running, none can be added or taken away, a restriction that file resources don't share.

**`type` and `memory_store_id`.** Together they identify the resource kind and the particular store, whose ID looks like `memstore_...`.

**`access`.** The field is optional. Deleting the line changes nothing here, since `read_write` is the default. The alternative is `read_only`, the right value for any store that the agent has no need to modify.

**`instructions`.** Also optional, this text gives guidance specific to the session and is capped at 4,096 characters. C# and Go capitalize both optional fields, as `Access` and `Instructions`.

**What the listing lacks.** No line tells the agent where the store is mounted, and none is needed. The platform adds a brief description of each mount to the system prompt, covering the display name, mount path, access mode, the store's `description` and the `instructions` given above.